**Questions and answers: long PowerPoint decks with Claude for M365**

*How many slides can a deck have?*
The guidance for Claude for M365 in PowerPoint gives bands rather than a cutoff. Decks under 100 slides work well. From 100 to 199 slides the risk is higher, so requests should be narrower. At 200 slides or more, use is at your own risk. The bands show direction and are not measured values.

*What is the risk being described?*
Sessions with larger files more often end on a step that never finished. An unfinished step is how Claude for M365 detects that Office crashed, was force quit, or reloaded. Bigger files also make sessions longer.

*Is a 99-slide deck safe and a 100-slide deck unsafe?*
No. Risk climbs steadily with file size and has no sharp threshold, so the band edges serve as guides.

*Why does PowerPoint slow down when Claude edits it?*
Claude for M365 works inside the Office app itself. A file with many shapes can slow the app or cause it to stop responding, as very large ranges and heavy formulas can. Heavy tasks do this to Office with or without Claude.

*Does having Excel open at the same time matter?*
It can. Each Office app runs in its own process, but the apps share the computer's CPU and memory, and Office starts monitoring add-in memory after the device's memory use passes 80%. When a task spans apps, for instance a workbook and a deck, ask Claude to complete its work in one app before it moves on to the other.